`files_from_dir()` is the Claude Python SDK helper for uploading a custom Agent Skill as a whole directory. Its counterparts are `Upload::from_dir()` in the Rust SDK and `ant apply` in the CLI. The Python example below imports the helper from `anthropic.lib` and sends the full `financial_skill` folder as a new version of an existing Skill.

```python
from anthropic.lib import files_from_dir

client = anthropic.Anthropic()

new_version = client.skills.versions.create(
    skill_id="skill_01AbCdEfGhIjKlMnOpQrStUv",
    files=files_from_dir("financial_skill"),
)
```